`permissions.denyInsteadOfPrompting` is a Claude Code setting that denies calls that would wait on a permission prompt, and it continues to apply in later runs. Set it to `true` in your user or managed settings. The related CLI flag, `--permission-prompts none`, which you pass to unattended `claude -p` commands, lasts for one run only.